A Claude Code API request that times out or hits a connection error may fail without ever receiving a server request ID such as `"req_011..."`, which leaves `request_id` with nothing to report. Such a failure can still be identified in OpenTelemetry data, because the client generates its own UUID and sends it in the `x-client-request-id` request header. On the `claude_code.api_error` event, which Claude Code logs for failed API requests, that UUID appears as the `client_request_id` attribute.